**Q: Everything we send to the Claude API goes through one key, so can I report a single preserved-thinking break rate for the whole product?**

Split it by traffic class instead. Preserved thinking is the check that invalidates a replayed `thinking` block when earlier parts of the conversation have changed, and breaks come from how a given harness carries its history. Two paths that share an API key are still different harnesses: an interactive chat path and a background agent loop, for example, count separately. List your distinct traffic classes while scoping the migration. Then run the break profile (which conversations break, and where), the fixes and every later validation once per class, so each fix is proven on the traffic it was written for.